**A one-off terminal check of a Bundle's hosts with curl**

Rafael is on call and wants a quick look at the hosts that a Claude Tag Bundle allows or blocks. He has a shell open and no wish to write a program for a single lookup.

List Bundle Domains, a beta endpoint of the Claude API, can be called directly with curl. He sets `BUNDLE_ID` to the Bundle's identifier, which starts with `capp_`, and `ANTHROPIC_API_KEY` to his key, then runs:

```bash
curl https://api.anthropic.com/v1/organizations/claude_tag/bundles/$BUNDLE_ID/domains \
    -H 'anthropic-version: 2026-10-21' \
    -H 'anthropic-beta: experimental-claude-tag-2026-10-21' \
    -H "Authorization: Bearer $ANTHROPIC_API_KEY"
```

The API key travels as a Bearer token in the `Authorization` header. That header uses double quotes so the shell expands the variable, while the two fixed headers use single quotes. With no `limit` given, the reply holds up to 20 entries, newest first.